**Is there a number for reasoning length in the response?**

*We added a "think carefully" line to our system prompt last week. My manager wants numbers on whether Claude reasons more now. Can the API report that?*

Yes. With adaptive thinking, where Claude decides for each request whether to think and for how long, the response's usage object reports the amount. Read `usage.output_tokens_details.thinking_tokens`:

```json
{
  "usage": {
    "output_tokens": 505,
    "output_tokens_details": {
      "thinking_tokens": 163
    }
  }
}
```

In this response, `output_tokens` is 505 and `thinking_tokens` is 163. One response tells you little, because adaptive thinking starts over on every request. Log `thinking_tokens` across a sample of your real traffic, and you can see what the prompt change did.